**Q: Can Claude run numbers on equity or vesting through Ravio, or is it just salary lookups?**

It can do calculations as well. The Ravio MCP, Ravio's connector in the Claude marketplace, includes three calculation tools: `calculate_equity_upside`, `calculate_hourly_pay` and `calculate_vesting_schedule`. Going by their names, two concern equity compensation (equity upside and vesting schedules), and the third concerns hourly pay. They are listed with the connector's other tools, which include lookups such as `find_job_positions` and band tools such as `create_bands_from_market`. To use the Ravio MCP you need an Admin, HR, Market Analyst, or Recruiter role on a paid Ravio plan.